Linear, the product development system listed in the Claude Marketplace, supports linked billing, a feature that is in beta. It comes with a condition: Anthropic must bill the Claude Platform organization directly. An organization that meets this condition can be linked in Linear, after which Anthropic bills it for the Claude usage that takes place in Linear.